An independent bookstore's owner has a dozen Facebook ads and no clear sense of what to do with each. Running `quickdesign meta radar --account act_X --human` in the QuickDesign CLI sorts her creatives into four categories, and the QuickDesign skill pairs each one with a recommendation.

A `winner` has a high grade and meaningful spend, and the advice is to scale its budget. A `high_potential` ad also grades high but has had low spend, so it should get more budget as a test. An `iteration_candidate` shows middling metrics and calls for reworking the creative with a new hook or visual. An `underperformer` has a low grade and should be paused or killed, with its budget reallocated.

Spend is what separates the first two: her well-graded author-event ad with little spend so far would be one to test further before treating it as proven.